The use-case-triage skill of the ai-governance-legal plugin (anthropics/claude-for-legal) tells non-lawyer users where to find an attorney, solicitor, barrister or other authorised legal professional. It names the professional regulator's referral service as the fastest starting point. That means the state bar in the US, the SRA or Bar Standards Board in England & Wales, the Law Society in Scotland, NI, Ireland, Canada or Australia, or the equivalent body in the user's jurisdiction.